**Q: I'm mostly interested in channel-level work. Does the vidIQ connector for Claude have more than one or two tools for that?**

It does. The vidIQ listing in the Claude marketplace includes these channel-related tools:

```
vidiq_channel_stats
vidiq_channel_search
vidiq_get_channels_by_ids
vidiq_user_channels
vidiq_channel_videos
vidiq_channel_performance_trends
vidiq_channel_analytics
vidiq_subscriber_insights
vidiq_similar_channels
```

That is nine tools whose names refer to channels or their subscribers. The listing's description matches them in two places: it says Claude can research YouTube channels and performance data through vidIQ, and it says Claude can analyze connected channels with YouTube Analytics.